`reset()` in Anthropic Sandbox Runtime (srt) removes, on Windows, the access control entries (ACEs) that the session added, with one exception: the write grants on `allowWrite` roots and the denies beneath them are kept for the next session. What gets removed is refcounted across the user's concurrent hosts through the per-user session DB. After an unclean exit, a crash-recovery pass on the next `initialize()` does the cleanup.